Getting J.Crew's AI stylist, Style Advisor, from plan to its November 12, 2026 launch involved two groups at the company. The product team produced a working prototype, and the engineers carried it into production. The prototype that passed between them was built in Claude Code with Anthropic's Claude Opus 5.5.